**Odd thing: I published our second Linked billing app and never saw the Prove your domain step, even though its redirect URI is on a different domain from the homepage. Did I miss something?**

Probably not. When domains that your organization proved earlier cover both the app's homepage and each of its non-local redirect URIs, the Claude Console leaves **Prove your domain** out of publishing. In that case the usual requirement that redirect URIs sit on the homepage's domain is also lifted. Local redirect URIs, meaning those on `localhost`, `127.0.0.1`, or `[::1]`, don't count toward the check. A proven domain includes its subdomains and stays proven. Organizations with invoiced billing don't prove a domain either. Linked billing belongs to Claude Platform OAuth, which is in beta.